**The bucket broke yesterday and the alert came today**

That lag is normal for customer-owned storage, because Anthropic checks a bucket only once per day and a change can go unreported for a day or longer. After a check fails, expect roughly 15 more minutes in the usual case before `external_storage.failed` arrives. After a repair, the next passing daily check is usually followed within minutes by `external_storage.recovered`. Both are events of Claude API organization webhooks, which are in beta.